Being the P1 contact for a support team's escalations channel does not have to mean a mention for every urgent ticket. The contact can ask to be mentioned solely when there is a decision to make, and the request goes in a reply beneath any post Claude has made. Claude Tag supports this because its mentions follow its instructions: it mentions a person only where it has been told to.